**I set a budget on a session. Where in the Console can I see how much of it has been spent?**

Open the session in the Claude Console session viewer and check the **Session** tab of the Inspector. The Inspector is a resizable side panel with five tabs: **Session**, **Events**, **Tools**, **Resources**, and **Threads**. For a Claude Managed Agents (beta) session, the **Session** tab holds the session's details and metadata, its cumulative cost over time, and its spend against the budget. That last item appears only when the session has a budget set. Keep in mind that a budget's amount is in cents, so `"500"` is $5. Only Developers and Admins can use the viewer.